Threshold compaction (beta) makes the Claude Messages API summarize older context automatically at a token threshold. In the Python SDK, basic usage passes the beta header and the `compact_20260112` edit, then appends the response content, with any `compaction` block holding the summary, to the messages.

```python
client = anthropic.Anthropic()

messages = [{"role": "user", "content": "Help me build a website"}]

response = client.beta.messages.create(
    betas=["compact-2026-01-12"],
    model="claude-opus-5-6",
    max_tokens=16000,
    messages=messages,
    context_management={"edits": [{"type": "compact_20260112"}]},
)

messages.append({"role": "assistant", "content": response.content})
```